**Reviewing a migration diff from Google managed to Anthropic managed Claude. Beyond the client line, what changes should I expect to see?**

Expect few in SDK code. After the client swap to Claude Models on Google Cloud (Anthropic managed), Messages API calls stay as they are, apart from model IDs and features.

For models earlier than Claude 4.6, the `@` before the snapshot date becomes a hyphen, so `claude-haiku-4-5@20251001` should now read `claude-haiku-4-5-20251001`. Also ask the author whether each feature the code uses was checked against the new offering's feature support.

Raw cURL requests are the exception to the small diff. Each one needs a changed URL, changed headers, and a changed body.